When an MCP server is on Claude Code's allowlist and is still blocked, one cause to check is the denylist. Adding a server to `allowedMcpServers` does not lift a denial, because the deny entry wins whenever a server matches both lists. The setting that holds those overriding deny entries is `deniedMcpServers`, so look there for a matching `serverName`, `serverCommand` or `serverUrl`.